**A webhook handler that hears nothing about an open call**

An integration that wakes only on webhooks can miss a tool call entirely while the agent is occupied with other work. To see such calls it must also keep a stream open or list the events of sessions whose status is `running`. The gap arises in Claude Managed Agents sessions created with async tools, which let the agent continue past unanswered calls. Those sessions do not go idle while other work can proceed, and the notification that depends on an idle, `session.status_idled`, might never be sent.